Anthropic's standard retention policy governs the data of any Claude `/v1/messages` request that contains `mcp_servers`, and zero data retention (ZDR) arrangements do not cover it. HIPAA eligibility is absent for such requests as well. The parameter that brings these terms into play belongs to the MCP connector, a beta feature through which the Messages API calls tools on remote Model Context Protocol servers.